`managedMcpServers` is where an administrator decides how much access Claude gets through the local Microsoft 365 connector for Claude Desktop. The connector has its own entry there, and that entry supports three kinds of control: changing the Microsoft Graph read scopes that the connector requests, granting write scopes, and blocking content according to its sensitivity label. These controls belong to the local connector. Write actions on the remote Microsoft 365 connector are covered by separate guidance.